`https://identity.anthropic.com/agents` is the issuer of the identity tokens that Claude Tag exchanges at a Google Cloud workload identity pool. A Google Cloud organization policy can restrict which issuers your workload identity pools may trust. If such a policy is in place, allow this URL first, before you set up the Google Cloud identity connection that lets Claude call Google Cloud APIs.